A museum's developer is hunting for savings in two Claude API workloads: a visitor Q&A kiosk and a bulk job that writes catalog descriptions through the Batch API. The kiosk's `response.usage` logs show steady prompt cache reads. The bulk job shows some cache misses, and the developer is ready to rewrite its prompts to find what broke.

Neither workload calls for a caching change on that evidence. A prompt cache that already reads well needs nothing, so the kiosk stays as it is. The misses in the bulk job come from batch requests running concurrently, and concurrent-batch misses aren't cache breakers. A real breaker is dynamic content sitting above the cache breakpoint, which gets fixed by moving it into the user turn. If the shared prefix is static, the developer can record caching as a skipped lever and look at other costs.